**I thought the only places to give an agent our team's best practices were the system prompt or a tool. Is there a dedicated field?**

There is. A Claude Managed Agents agent has an optional `skills` array, and its purpose is to supply customized "best-practices" context with progressive disclosure. You pass it to `agents.create()` as part of the agent's configuration, where it is a separate field from `system` (the system prompt) and `tools`. The array can hold a maximum of 500 skills. Sessions reference the agent by ID, and a session that needs different skills can override `skills` for itself alone by using the `agent_with_overrides` form of its `agent` field.